`isAgentMessage()`, `isAgentToolUse()`, `isAgentMcpToolUse()`, `isSessionStatusIdle()`, `isSessionError()` and `isSessionStatusTerminated()` are checks on an event from a Claude Managed Agents session stream in the Anthropic Java SDK (beta namespace). Each reports whether the event is of that kind. After a check passes, an accessor such as `asAgentMessage()`, `asAgentToolUse()`, `asAgentMcpToolUse()` or `asSessionStatusIdle()` returns the typed event so its fields can be read.

```java
if (event.isAgentToolUse()) {
    var call = event.asAgentToolUse();
    System.out.println("\n[Using tool: " + call.name() + "]");
}
```